`user_input`, found under `tools.agent_toolset_20260401.configs.web_fetch.url_sources` in the Anthropic Terraform provider's `anthropic_beta_bedrock_agent` data source, says whether URLs in the text of user messages may be fetched by a Managed Agents agent on Amazon Bedrock. It has just two read-only variants, `all` and `none`. Its sibling `server_tool_results` has two more, `except` and `only`, and those carry tool lists.

```text
tools.agent_toolset_20260401.configs.web_fetch.url_sources
  user_input:          all, none
  server_tool_results: all, except, none, only
```